# Questions and answers: product surfaces in plugin analytics

These answers concern the Claude API endpoint `GET /v1/organizations/analytics/plugins`, which reports plugin installs and invocations.

**Which values does the `product` dimension take?**
Three: `chat_cowork_unified`, `claude_code` and `cowork`. They are the only surfaces with plugin attribution. The first refers to Chat and Cowork unified, meaning Cowork's features inside claude.ai chat.

**Can any organization filter on `chat_cowork_unified`?**
No. As a `filter[]` value it is accepted only where Chat and Cowork unified is available.

**Is the `third-party` row tied to one surface?**
It is not. `third-party` is an aggregate bucket rather than a plugin, and it gathers plugin activity from any surface when the reporting client gave no plugin name. Even an organization's own plugins can feed it while also appearing in their named rows.

**Why might `anthropic-skills` shrink after Chat and Cowork unified is turned on?**
That row reflects skills that the Claude desktop app adds to some of its sessions. Skills used in chat or cloud sessions almost never add to it, so when work shifts to those places the row can fall although skill use has not.

**How are the other filter values written?**
A `plugin_name` value matches regardless of case. A `user_id` value is the tagged id, `user_...`, that responses emit. An `rbac_group_id` value is either a bare group UUID or the tagged `rbac_group_...` id seen in responses and in the spend-limits API, and it matches users who held the group at any point during each covered UTC day.